Some guidance should hold in every Claude conversation no matter who is asking: how responses are formatted, what tone they take, or what context the whole organization shares. Uniform behaviors like these are the best fit for organization instructions, which owners set on Team and Enterprise plans. Owners can also use them for compliance guidance, communication standards, and context specific to their field, across chat, Claude Cowork, and Claude Code.